Stability, validation, recovery and trust are four needs that an organization has when it releases new versions of Agent Skills. Pinned versions give production its stability. Latest versions let development and testing validate a change first. A rollback plan, built on the last known-good version, handles recovery from a release that fails evaluations. Checksums and signed commits supply integrity verification. Those four practices form the versioning strategy recommended for enterprise Agent Skills on Claude Platform.